A startup generates maintenance manuals for elevator manufacturers with the Claude Agent SDK. One process serves all twelve manufacturers, and the team wants Anthropic to be able to tell each manufacturer's traffic apart.

User profiles fit this goal. A user profile is a record for one end customer, identified by a `uprof_` ID, so a safety restriction or ban can apply to that customer instead of the whole organization. The Claude Agent SDK and Claude Code send the ID as a custom header:

```text
anthropic-user-profile-id: uprof_011CZkZCu8hGbp5mYRQgUmz9
```

A custom header applies to the entire process, so the shared process has to go: run a separate one for each manufacturer, each with its own ID. Authenticate with a credential from the organization that created the user profile, not a claude.ai login. A team on Amazon Bedrock should contact its account team instead of using this method.